**Q: If I join a second Anthropic Interviewer study, is it treated as totally separate from my first?**

Not necessarily. Under the terms for sessions completed on or after March 23, 2026, Anthropic may analyze your responses together when you participate in more than one Anthropic Interviewer study. The purpose is to understand how perspectives change over time. For instance, if you finish one interview in April 2026 and take part in another study some months later, Anthropic may look at both sets of answers side by side to see whether your views shifted. Anthropic Interviewer is the research survey tool offered on Claude Free, Pro and Max.